A developer debugging a choppy typing animation might want to fetch yesterday's text fragments from a Claude Managed Agents (beta) session and inspect them. That fetch is not possible. The session history at `GET /v1/sessions/{session_id}/events` never contains the fragments, each session thread's history omits them too, and there is no way to re-request the ones that were missed. The fragments travel in `event_delta` events, introduced by `event_start`, and both types are live-stream-only.